Access tokens on Claude Platform can't read a flagged message that was sent with a user profile. When such a read goes to the Safety Cases API, the beta interface for investigating the Safety Cases that Anthropic sends an organization, the result is a 404 error. Anthropic writes that message's Transcript file to the workspace's Case bucket, provided that the workspace has a Case bucket.